"Anthropic managed", the parenthetical in Claude Models on Google Cloud (Anthropic managed), marks the offering that follows the Claude API's rules. What is true of the Claude API is true here unless a platform difference or a feature-availability difference is documented. Vertex AI, now called Claude Models on Google Cloud (Google managed), is a separate Google-operated offering with its own endpoints, request format and feature set. Its feature limits should not be applied to the Anthropic-managed platform, and its client `AnthropicVertex` should not be used for it.